# Which credential should call the Admin API?

The Admin API manages a Claude Console organization through endpoints under `/v1/organizations`. It rejects one common credential outright: API keys scoped to a single workspace can't call it. The accepted options are an `org:admin` OAuth token, an Admin API key, and a personal or service account key that isn't scoped to one workspace. The OAuth token and the Admin API key can be created only by organization admins, and this guide compares those two.

**Pick the OAuth token if you manage service accounts.** It covers every endpoint used in the Claude Cookbook's Admin API notebook (published August 26, 2026), service accounts included. Get it with the `ant` CLI:

```
ant auth login --profile admin --scope org:admin
```

A browser opens, you choose the organization, and a refreshable token is saved under `~/.config/anthropic/`. In the Anthropic Python SDK, `anthropic.Anthropic(profile="admin")` loads it. The `profile` value is whatever name you gave to `--profile`.

**An Admin API key is enough if you don't.** You create it in Claude Console → Settings → Admin keys, and it begins with `sk-ant-admin01-`. Its coverage is everything except service accounts and workload identity federation.

**Support both if the script has several users.** The notebook prefers a key stored in a `.env` file as `ANTHROPIC_ADMIN_API_KEY` and falls back to the OAuth profile when none is set:

```python
load_dotenv()
ADMIN_KEY = os.getenv("ANTHROPIC_ADMIN_API_KEY")
PROFILE = os.getenv("ANTHROPIC_PROFILE", "admin")

if ADMIN_KEY:
    client = anthropic.Anthropic(api_key=ADMIN_KEY)
else:
    client = anthropic.Anthropic(profile=PROFILE)
```

With this order the key wins whenever it is present, so leave `ANTHROPIC_ADMIN_API_KEY` unset for a run that needs service account endpoints.